**Q: I'm tidying up the TypeScript MCP weather server. Can I replace the `??` fallbacks in `get_alerts` with defaults that apply when a key is missing?**

Keep the `??` operator. The National Weather Service API sends nulls for these alert fields instead of omitting them, so a default that only applies to missing keys would not fire. The `??` operator catches those nulls and substitutes a string. This is how the `get_alerts` handler in the Model Context Protocol (MCP) weather server tutorial (TypeScript MCP SDK 2.0.0 or higher) maps the response, where `alertsData` is the parsed API reply and `Alert` is the type of one alert:

```typescript
const alerts: Alert[] = (alertsData.features ?? []).map((feature) => ({
  event: feature.properties.event ?? "Unknown",
  area: feature.properties.areaDesc ?? "Unknown",
  severity: feature.properties.severity ?? "Unknown",
  description:
    feature.properties.description ?? "No description available",
  instructions:
    feature.properties.instruction ?? "No specific instructions provided",
}));
```